**"Not specified", no preamble: instructions for a combined legal summary**

Missing information should appear as "Not specified", the reply should skip any preamble, and bullet points should sit under XML headers like `<parties involved>`. These instructions shape the combined summary in the Anthropic Python SDK example of meta-summarization, where per-chunk summaries are merged into one. The prompt also lists the details to extract, and the system prompt casts Claude as a legal expert. The list `chunk_summaries` is joined and placed inside `<chunked_summaries>` tags within `final_summary_prompt`.

```python
final_summary_prompt = f"""

You are looking at the chunked summaries of multiple documents that are all related.
Combine the following summaries of the document from different truthful sources into a coherent overall summary:

<chunked_summaries>
{"".join(chunk_summaries)}
</chunked_summaries>

Focus on these key aspects:
{details_to_extract_str}

Provide the summary in bullet points nested within the XML header for each section. For example:

<parties involved>
- Sublessor: [Name]
// Add more details as needed
</parties involved>

If any information is not explicitly stated in the document, note it as "Not specified". Do not preamble.
"""

response = client.messages.create(
    model="claude-opus-5-6",
    max_tokens=16000,
    system="You are a legal expert that summarizes notes on one document.",
    messages=[
        {"role": "user", "content": final_summary_prompt},
    ],
)
```